**Guarding code against Zoom SDK differences**

Code written against the Zoom Contact Center SDK can run into a method or event that is unavailable or an optional field that is absent. To handle this, an integration can check that methods and events exist before calling them, place adapters between SDK payloads and its own domain model, and avoid fixed assumptions about optional fields. The partner-built Zoom plugin for Claude, in the anthropics/knowledge-work-plugins repository, recommends these three practices in its Contact Center versioning notes under the name "Defensive Design".